A data engineer named Tomás launched a long job from his office workstation, then went home. On his personal laptop he thinks of a correction, and he assumes he has to log into the workstation remotely because that machine started the work.

He doesn't. If the job is a Claude Code cloud session, meaning a session running on cloud infrastructure, any machine where he has signed in with `claude auth login` can send it a follow-up, wherever the session executes:

```bash
claude auth login
claude -p "Skip the archived partitions" --cloud <session-id>
```

This works because the Claude Code CLI authenticates with his Anthropic account credentials and transmits no local session state. Nothing on the originating workstation is needed for the message to reach the session.